**Q: I've been building a plugin marketplace in a public GitHub repo and want a dry run before hooking it up to claude.ai. A colleague told me the Claude API can check it without actually connecting anything. True?**

Your colleague is correct. The Validate Plugin Marketplace Repository endpoint checks whether a plugin marketplace held in a public GitHub repository would synchronize into claude.ai:

```
POST /v1/organizations/plugin_marketplaces/validate_repository
```

The check neither connects the marketplace nor stores it. This endpoint is meant for public GitHub repositories. For a marketplace that you would rather upload as a `.zip` of its directory, the Claude API has a companion endpoint, Validate Plugin Marketplace Archive, at `POST /v1/organizations/plugin_marketplaces/validate_archive`.